**Q: Writing client-side validation for a form that builds Claude Tag domain entries. Should an empty list of methods or ports pass? What about a very long one?**

Reject both. In the Claude Tag API (beta, Claude Enterprise organizations only), the fields that you send in a domain entry's `match` object are lists that select requests, such as `ports`, `methods`, and `path_patterns`. Each of those lists needs at least 1 item and can hold at most 100.

So `"methods": []` fails, and a `path_patterns` list with 101 patterns fails too. Either request gets a `400` response with no error code, which leaves your form nothing specific to branch on. Checking the 1–100 range before sending lets you show a clearer message. The limit applies to each list separately.